Priya runs platform tooling for a logistics company whose teams reach Claude in different ways: one directly, one through AWS, one through Google Cloud. She needs to rename the endpoint that receives their exported spans and wonders whether the same operation exists on every route.

It does. The Claude API's Update a Telemetry Destination endpoint, POST `/v1/organizations/telemetry_destinations/{destination_id}`, changes a destination's settings, state or workspace coverage. A telemetry destination is an OTLP/HTTP endpoint that receives OpenTelemetry spans. The base URL and authentication differ by route:

- **Direct Claude API:** `https://api.anthropic.com`, with an API key as a bearer token.
- **Claude Platform on AWS:** `https://aws-external-anthropic.$AWS_REGION.api.aws`, signed with AWS SigV4.
- **Google Cloud (Anthropic managed):** `https://claude.googleapis.com/v1/projects/$ANTHROPIC_GOOGLE_CLOUD_PROJECT/locations/global/claudeOrganization/invoke`, with a bearer token from `gcloud auth application-default print-access-token`.

Priya appends the same path to whichever base URL applies and sends at least one field, in her case `display_name`.